The Zapier plugin, as listed in the Claude marketplace, names eight services for which it offers triggers and actions, the parts from which its automations are built. In the order the listing gives them, they are Facebook Lead Ads, Typeform, LinkedIn, Instagram, YouTube, Google Ads, Telegram, and webhooks. These names close the headline description of the plugin.